To get a Zoom Meeting SDK Electron app into a meeting, a developer should have several credentials ready. The meeting is identified by its `meetingNumber` and password, the backend produces the Meeting SDK signature/JWT, and the app has its own Client ID and Secret. Flows where a host starts the meeting may also need a ZAK. This list is the "Confirm Required Credentials" step of the Meeting SDK Electron 5-Minute Preflight Runbook in the partner-built Zoom plugin for Claude.